Tomas works for a national cyber defence agency outside the United States. Reading about Specialized Access in Anthropic's Cyber Verification Program, he sees an American authorization named and assumes his agency gets no credit for the accreditation that its own government runs.

The Government Entities provision in the Cyber Verification Program Security Requirements offers a second route. It accepts a FISMA Authority to Operate with an annual independent Inspector General assessment against NIST SP 800-53, or an equivalent national scheme. A government entity covered by an equivalent national scheme satisfies the same three Specialized Access requirements: Managed Devices and Malware Protection, Background Checks, and Incident Procedure.

Tomas's question is therefore whether his country's scheme is equivalent to the FISMA arrangement. If it is, those three requirements are met. Every other requirement continues to apply to his agency, exactly as it does on the FISMA route.